**Old and new CA side by side on a tunnel**

Rotation without downtime depends on a period in which the outgoing certificate authority (CA) and its successor are both active. MCP tunnels on Claude Platform, currently a research preview, leave room for exactly that: the ceiling is two active CA certificates per tunnel at any moment. The successor reaches the tunnel through the upload endpoint of the Tunnels REST API:

```http
POST /v1/tunnels/{tunnel_id}/certificates
```